The MCPB manifest, which describes a local stdio MCP server packaged with its runtime, has six required top-level fields in schema v0.4. `manifest_version` is the schema version and is set to `"0.4"`. `name` is the package identifier, written in lowercase with hyphens, and it must be unique. `version` is the semver version of the package itself. `description` is a one-line summary shown in the marketplace. `author` has the shape `{name, email?, url?}`. `server` holds the entry point and launch configuration.